**Editing memory files from inside Claude Code**

*Quick one: how do I open my CLAUDE.md or the auto memory to change it?*

Use the `/memory` command:

```
/memory
```

It opens the CLAUDE.md and auto memory files so that you can edit them. Both kinds of file load into Claude Code's context window before you type your first prompt, so their contents take up tokens from the start of a session. The command pairs naturally with `/context`: that one reports usage and shows which CLAUDE.md and auto memory files loaded, while `/memory` is the one for opening and changing them.